After a few minutes of conversation, Claude can run a design task with a user's own standards from then on. One route is to turn the work just completed into a new skill, and the other is to revise a skill that came with a plugin. In Claude Cowork, a message like "Make what we've done in this task so far into a skill, or edit the /design-handoff skill with my feedback." requests this. The skill named there, `/design-handoff`, ships with the Design plugin.